Some Claude Code tasks consist mostly of writing files and running common filesystem commands like `cp`, `mv`, `mkdir`, or `touch`. One permission mode lets both go ahead without a prompt. Its reach is limited: network requests, and other shell commands outside the read-only command set, require either a `permissions.allow` rule or an entry in `--allowedTools`. Actions that no permission mode auto-approves stay unapproved in this mode too. To get this baseline in a non-interactive `claude -p` run, add `--permission-mode acceptEdits`.